**Q: I pasted our product spec into one chat in my Claude project. Since the chats are all in the same project, the others have that spec as context too, correct?**

Not automatically. Context is not shared across chats within a Claude project unless the information is added to the project knowledge base, which is the upload space on the right side of the project's main page.

To make the spec available everywhere in the project, click the "+" button in the knowledge base and upload it as a document or text file. Claude then uses it as context across all of your chats within that project. The same goes for anything useful that came out of one chat: add it to project knowledge if the other chats need it as context.